Comparing how competitors word their messaging and what offers they make starts with collecting their ads. Markifact claims, in its Claude marketplace listing, that its tool gathers competitors' ads from Facebook, Instagram, Google, TikTok and LinkedIn, retrieves the copy, creatives and dates, and then makes that comparison. The tool making these claims is Markifact's Ad Library MCP, offered through the plugin Ad Library by Markifact.